Classification code often sets a tight output limit because the expected answer is a single short label. After a move from Claude Haiku 4.5 to Claude Haiku 5.5, that request remains valid, yet it may come back with only a `thinking` block and no label. The cause is how `max_tokens` is counted on Claude Haiku 5.5: thinking tokens draw from it, so a small limit can be reached during thinking and before the text begins.